**Telling which tool calls came from Code Mode code**

In an OpenTelemetry backend, a Bash command run from JavaScript in Claude Code's experimental Code Mode is still reported under the name `Bash`, in `tool_decision` and `tool_result` events. The tool name therefore can't separate calls from code from calls that Claude made directly. The identifier can: query for a `tool_use_id` beginning with `repl_` or `toolu_cc_`. That filter won't return the events of `REPL`, the tool that executes the code, because its events lack both prefixes. Claude Code v2.1.329 or later is needed to combine Code Mode with OpenTelemetry events.